To see which resources, such as a `file` or `github_repository`, are attached to a Claude Managed Agents (beta) session, call `GET /v1/sessions/{session_id}/resources`, known as ListResources. Work on a single item goes through `/v1/sessions/{session_id}/resources/{resource_id}`. Taking it off the session is a `DELETE` (DeleteResource), changing it is a `POST` (UpdateResource), and reading it is a `GET` (GetResource). Python and TypeScript offer these as `list`, `delete`, `update` and `retrieve` on `client.beta.sessions.resources`.